# Worked Example: Collecting Data for Two Named Wallets in Tres Finance

A user of the TRES Finance plugin for Claude Code wants a Commit (Tres Finance's on-chain data collection run) for only some wallets. The `tres-data-collection-commit` skill requires its steps in order and forbids skipping the user-selection steps, since its purpose is to capture what the user intends to collect before the mutation fires. At Step 3 this user answers "Specific wallets".

The skill first has Claude fetch the org's wallets, so the user picks from real options:

```graphql
query ListWalletsForCommit {
  internalAccount {
    totalCount
    results {
      id
      name
      identifier
      parentPlatform
    }
  }
}
```

The results are to be shown as a numbered plain-text list giving each wallet's name, short address and platform:

```
1. Treasury Hot (0x1887...3Cdd, ETHEREUM)
2. Cold Storage (bc1q...xyz, BITCOIN)
3. Ops Main (0x89Ba...92a8, POLYGON)
```

Three wallets fit in full. Had the org held more than about 25, the list would stop at the first 25, with a note that the user can reply with wallet names, addresses or IDs to narrow down.

The user replies conversationally: "Treasury Hot and Cold Storage". The skill instructs Claude to turn those two names into their internal account `id` values from the query results, because the mutation must never be called with an unresolved name. If the user had named a wallet that could not be confidently matched, the instruction is to ask for clarification instead of guessing.